A custom role in Claude Enterprise can switch off skill sharing and project sharing for one group's members. (A skill is a packaged workflow for Claude, and a project is a workspace with its own context and files.) This lets the product hold part of a tighter rule for that group, such as approve-first, where nothing built there is shared until it's approved, while other groups build and share more freely. The role covers only part of such a rule; a reviewer and a policy can enforce it as well.